A craft brewery's fermentation readings are served by a small tool server that has no public address. So that an agent can answer brewers' questions, the developer exports the readings to a file every hour, and the answers are always a little stale.

Claude Managed Agents (beta, header `managed-agents-2026-04-01`) connects to two kinds of MCP (Model Context Protocol) servers. One is a remote server that exposes an HTTP endpoint. The other is a private server, which is reached through MCP tunnels. If the brewery's tool server is an MCP server, a tunnel fits its case and can replace the hourly export. A supplier's MCP server with a reachable HTTP endpoint would belong to the remote kind. The developer declares the servers on the agent through the MCP connector.